A county IT technician, Marcus, is sorting a mixed inventory before a Claude for Government rollout: some laptops locked in Windows S mode, many older Windows 10 desktops, and a few Windows Server 2022 machines. He needs to know which ones can take the app and which build to send.

The S mode laptops come off his list, because a device in Windows S mode cannot run Claude Desktop. For the Windows 10 and Windows Server 2022 machines, he should deploy Claude Desktop 6.28899.6 or later. On those two operating systems, Cowork, the agentic workspace in Claude Desktop, can fail to start when the app version is earlier than that. He then checks the remaining devices against the Claude Desktop system requirements for Windows version and architecture.